**Q: I used to keep my standing directions under Global instructions in Claude Desktop 3P. I saved something in Settings today and now my `CLAUDE.md` is empty. Did I lose my text?**

Your text should still be in Settings. In Claude Desktop on third-party (3P), where sessions run on the device, you edit standing directions in the **Instructions for Claude** box under **Settings > Your Claude**. Anything you entered earlier under **Global instructions** shows in that same box.

When you save the box, the app keeps the earlier text there and empties the `CLAUDE.md` file that held it. The empty file is expected, so open **Instructions for Claude** to read or change the text.